"Crunching numbers…" and "Almost there…" rotate on a timer in a personal budgeting app while Claude Opus 5.6 works through a year of transactions. The phrases are hard-coded and have no link to what the model is doing, and users have noticed.

Thinking titles replace that trick with real status lines. With this display setting, Claude Opus 5.6 can stream short titles that say what it's working on, and the interface can show each one as progress:

```text
display: "titles"
```

The titles take the place of the thinking summary, the text returned with `display: "summarized"`, so the app gets titles instead of that summary. Titles suit this screen because Claude Opus 5.6 returns each summary only after the reasoning ends. Thinking titles are in beta on Claude 4 and later models.